**Which skills make up inspection-to-capa in Claude for Manufacturing, and which steps does each cover?**

`inspection-to-capa` is Chain 2 of Anthropic's Claude for Manufacturing plugin, and it has two member skills that run in order: `ncr-writeup` → `root-cause-capa`.

- `ncr-writeup` is loaded from `../ncr-writeup/SKILL.md` for steps 2 and 3. Those steps write the nonconformance report (NCR) and search history for the same problem.
- `root-cause-capa` is loaded from `../root-cause-capa/SKILL.md` for steps 4 to 7. Those steps read the data on one timeline, propose ranked candidate causes, draft the 8D (the eight-discipline report) and produce the customer pack with a redaction pass.

Step 1 is the trigger, an inspection result or a suspect lot.